**Server-side context editing at a glance**

The server-side approach to context editing (beta) runs inside the Claude API and takes effect before the prompt reaches Claude. It clears specific content from the conversation history using two strategies:

- `clear_tool_uses_20250919` handles tool result clearing.
- `clear_thinking_20251015` handles thinking block clearing.

The two are configured independently of each other, so the settings chosen for tool results are separate from the settings chosen for thinking blocks. Requests need the beta header `context-management-2025-06-27`.